**Changing `task_budget` partway through a task (Claude Messages API, beta)**

`task_budget` is the advisory token allowance that Claude paces against across a whole agentic loop. It can be replaced mid-task: send a new `task_budget` in the top-level `output_config` on the next request, for example when the user asks for more work. The budget forms part of the rendered prompt, so prompt cache entries created under the old value won't match the new one. The feature needs a supported model, such as Claude Opus 5.6, and the `task-budgets-2026-03-13` beta header.

```python
# Python: next request, with the total raised from 64000
output_config = {
    "task_budget": {"type": "tokens", "total": 128000},
}
```